**What shapes can `created_by` take on a memory version?**

In Claude API memory stores (beta), `created_by` says who made the change that a version records. Its `type` is one of four:

- `session_actor`, with `session_id` (`sesn_...`): an agent acting during a session.
- `api_actor`, with `api_key_id` (`apikey_...`): a direct caller of the public API. The value identifies the key and is not the secret.
- `user_actor`, with `user_id` (`user_...`): a human, for example in the Anthropic Console.
- `service_account_actor`, with `service_account_id` (`svac_...`): a workload authenticated as a service account, for example via Workload Identity Federation.

```json
"created_by": {
  "session_id": "sesn_011CZkZAtmR3yMPDzynEDxu7",
  "type": "session_actor"
}
```

When the author wasn't recorded, the field is `null`.